Claude Platform on AWS lists eleven models for task budgets, the Messages API beta that gives Claude an advisory token allowance across an agentic loop. They are Claude Fable 5.2, Claude Fable 5.1, Claude Fable 5, Claude Opus 5.6, Claude Opus 5.5, Claude Opus 5, Claude Opus 4.8, Claude Opus 4.7, Claude Sonnet 5.6, Claude Sonnet 5.5 and Claude Haiku 5.5. The Claude Mythos family does not appear in that list in any version.